A value that starts with `GOCSPX-` and another that ends in `.apps.googleusercontent.com` are the two credentials an admin needs to connect Claude Desktop on third-party inference to Google's remote MCP servers, such as BigQuery. The first is the Client secret and the second is the Client ID. Both appear when a new OAuth client is made in the Google Cloud Console at **APIs & Services → Credentials → Create credentials → OAuth client ID**, where the application type to select is **Desktop app**.